**Q: Checking my reading of the Zoom plugin's Windows Video SDK delegate: users who leave get unsubscribed individually, and leaving the session tears down every subscription at once. Correct?**

Yes, that matches the example in the Zoom plugin's Video SDK skill (anthropics/knowledge-work-plugins). The `onUserLeave` callback receives a list of users and calls `UnsubscribeFromUser` for every one of them. The `onSessionLeave` callback makes a single call to `UnsubscribeAll()`, which cleans up all video subscriptions, both self and remote. Both methods belong to `m_videoManager`, the delegate's `VideoCanvasManager`, which tracks the video windows and canvases.

```cpp
void onUserLeave(IZoomVideoSDKUserHelper* helper,
                 IVideoSDKVector<IZoomVideoSDKUser*>* userList) override {
    for (int i = 0; i < userList->GetCount(); i++) {
        m_videoManager->UnsubscribeFromUser(userList->GetItem(i));
    }
}

void onSessionLeave() override {
    m_videoManager->UnsubscribeAll();
}
```